Surveyors at a civil engineering firm use agents that write site calculations to disk and produce summary spreadsheets. The firm is about to put a three-day-old backup back in place on self-hosted Claude Managed Agents, and someone asks whether the files survive, since "only the database" is changing.

Two groups of files don't survive without action:

- **Workspace files.** Sessions created since the backup lose their `/workspace` files unless those files are copied.
- **Files API outputs.** Any output written after the backup is lost. The ones that matter have to be downloaded while the new release is still running.

The second group sets the order of work. The spreadsheets delivered as Files API outputs in the past three days get downloaded before the new release is shut down. The team also lists the sessions started in that window, so that their `/workspace` files get copied.